**Q: When Claude uses the mcp-builder skill to write a Python server, it's pointed at the SDK's own README for the full docs, right?**

Yes. The Python MCP Server Implementation Guide in Anthropic's mcp-builder skill (anthropics/skills on GitHub) gives its own best practices and examples, and for complete MCP Python SDK documentation it tells Claude to use WebFetch to load this address:

`https://raw.githubusercontent.com/modelcontextprotocol/python-sdk/main/README.md`

That URL is the raw `README.md` file on the `main` branch of the `modelcontextprotocol/python-sdk` repository. The instruction follows the guide's short summary of FastMCP, the high-level framework for building MCP servers that the official SDK provides.